When an answer from the Claude API suggests that Claude misunderstood the prompt, two debugging questions are useful. Did Claude think at all? Search the response's `content` for `thinking` blocks and look at `usage.output_tokens_details.thinking_tokens`. Where did the misreading happen? A summary of the reasoning can reveal it, and you get one by repeating the request with `"summarized"` as the `display` value in `thinking`.